# Questions and answers about design-space-explore

These questions concern design-space-explore, the Claude for Manufacturing skill that generates batches of CAD variants in Autodesk Fusion.

**Why will it not create a part from nothing?**
The skill only makes variants of a model the engineer already has. Its stated reason is that this constraint keeps the output trustworthy and reviewable, where the alternative would be a pile of new geometry that nobody requested.

**Will any existing model work?**
No. Variant generation depends on a parametric model, one built from driving dimensions, so that changing a parameter such as `wall_thickness` causes the geometry to regenerate. The skill cautions that many real production models are not properly parametric, and automated variant generation will not work on those. It describes this as "the single biggest practical risk in the skill."

**Is a variant that fails to regenerate a sign of a bug?**
The skill says it is expected. Geometry that self-intersects, or a feature that fails to rebuild at a range extreme, happens routinely. One failure does not abort the batch. It is reported for that variant, together with what failed.

**Could another CAD system be supported?**
Fusion is the only implementation, and it sits behind one interface. The file `reference/cad-adapter.md` describes that interface and the connector behaviors that break a naive script. The skill writes the backend as `cad_backend` on the manifest, the document that describes the variants, so that a second CAD connector can drop in later with no contract change.